**Who handles isolation, egress and git credentials**

Responsibility for securing a Claude Code cloud session depends on whose infrastructure runs it. Under the default arrangement, an isolated, Anthropic-managed virtual machine (VM) carries out the session's file edits and shell commands. An organization can instead route sessions to its own infrastructure, and then its deployment has to take care of git credentials, network egress (outbound network traffic) and isolation. Claude Code calls this second arrangement a self-hosted environment.